**A `tool_use` block that vanished from the outgoing history**

A C#, Go, or Java developer who inspects a Claude request may notice blocks missing from an earlier turn. If that turn holds a `fallback` block (the marker of a model handover after a refusal), the removal is deliberate. Anything of four kinds that sits ahead of the final marker is taken out: all `tool_use` blocks, `server_tool_use` blocks lacking a result, `connector_text`, and thinking blocks. In these three SDKs, the beta client-side refusal fallback middleware does this before sending.